Most questions to a sailing-route assistant are quick, but "which harbors along this coast shelter from northerlies?" means reading twenty pilot guides. The developer wants that reading shared out while one agent still writes the answer.

Claude Managed Agents (beta) permits this for a one-question-at-a-time agent: when one question needs many sources read, it may delegate the reading to copies of itself. The roster of subagents is `{"type": "self"}`, dynamic workflows are disabled, and the `system` prompt has no sentence about starting a workflow run. In the Python SDK's `client.beta.agents.create(...)`:

```python
system="Answer one sailing question at a time. When it needs many guides read, delegate the reading to copies of yourself, then answer from their reports.",
multiagent={"type": "multiagent_20261001",
            "subagents": {"type": "enabled", "predefined_agents": [{"type": "self"}]},
            "workflows": {"type": "disabled"}},
```

Only a question spanning hundreds of documents keeps workflows on. The copies read; they do not re-answer or grade.